**Got my first page from the Compliance API Activity Feed. Which ID do I send to go forward, and which to go back?**

Send `last_id` as `after_id` for the next page, and send `first_id` as `before_id` for the previous one.

```bash
curl --fail-with-body -sS -G \
  "https://api.anthropic.com/v1/compliance/activities" \
  -H "x-api-key: $ANTHROPIC_COMPLIANCE_ACCESS_KEY" \
  -H "anthropic-version: 2026-10-21" \
  --data-urlencode "limit=2" \
  --data-urlencode "after_id=$LAST_ID"
```

Here `LAST_ID` is the unchanged `last_id` from your first response. The cursor parameter picks the page direction, and the endpoint's sort order picks the time direction. Activities sort newest first, so the next page holds older entries. Chats sort oldest first, so don't assume that `after_id` moves back in time on every endpoint.